**Q: How do I turn on async compaction for Claude? Is it generally available?**

It is still in beta, and only select models support it. Background compaction, which summarizes the history while the conversation carries on, runs through the Messages API and requires the beta header `compact-2026-09-04`. With the Python SDK, call the beta client and pass the header through `betas`:

```python
import anthropic

client = anthropic.Anthropic()
history = [
    {"role": "user", "content": "What are the main entities in a recipe app?"},
    {"role": "assistant", "content": "Recipe, Ingredient and Step."},
]

summary = client.beta.messages.create(
    model="claude-opus-5-6",
    max_tokens=16000,
    betas=["compact-2026-09-04"],
    messages=history.copy(),
    compaction={"type": "summarize"},
)
```

To make this run in the background, submit the call through a concurrency tool such as `ThreadPoolExecutor` and keep taking turns while it runs.